**What does Claude Tag do if the logs simply don't explain a problem? Any real example?**

Anthropic's case study on Carvana, the online car retailer, describes one. Carvana's customer verification team has Claude Tag watching the Slack channel where its software releases and errors arrive. One weekend, a strange deployment came through that the existing logs could not explain. Claude Tag did not give up on it. It opened a pull request to add better logging, which improved the system it was monitoring. This is a single reported incident from one Carvana team.